# Design note: the pane workspace of the Claude Desktop Code tab

Claude Code in the Desktop app lays out a session as panes that the user can arrange in any layout. The pane types are chat, diff, browser, terminal, file, plan, tasks, and subagent, and macOS adds the iOS Simulator.

**Arranging.** A pane moves when you drag its tab or the handle along its top, and it changes size when you drag an edge. The backslash shortcut closes the focused pane: `Cmd+\` on macOS, `Ctrl+\` on Windows.

**Opening.** The steps depend on which buttons the session has, and hovering over the icons at the top of the session reveals their names.

- With **Show side panel** or **Hide side panel**, show the panel if it is hidden, then choose a pane from the panel's list or **+** menu.
- With **Terminal**, **Changes** (the diff view), **Browser**, and **Files**, click the matching button. When a button isn't visible, select the pane from **View options** or **More > View options** in the **⋯** menu after the session title.

**Background tasks** and **Plan** open from the side panel or from those same View options menus, once the session has something to show in them.

**Multiple screens.** A pane such as the terminal or the diff can pop out into a separate window and dock back later. Claude keeps working in the main window meanwhile.

**Version.** Claude Desktop v1.2581.0 or later is required for the pane layout, terminal, file editor, and view modes. The update command is **Claude > Check for Updates…** on macOS and **Help > Check for Updates…** on Windows, while a Microsoft Store install updates in the Store.